REVIEW.md in anthropics/anthropic-sdk-ruby has reviewers report as Important a new runtime check of an API response (a model's tool input included), or a new runtime type check of input the caller's types cover, even in a language that doesn't enforce them, where the code could go on without it. A clearer error for a value that would fail anyway, idiom and robustness are not reasons. Exempt are null checks on optional values, values deciding security or permission questions, a tool runner parsing tool input into the tool's declared type, and reading into a possibly non-object error body where the read would otherwise throw, its fields passing through as-is.